An agency maintains an older PHP booking system for a chain of hair salons. A developer pastes in a working Claude streaming example, and the page crashes with `Unknown named parameter $model`.

The installed version of the Claude PHP SDK is the cause. Releases up to and including v0.4.0 accepted one `$params` array, so they have no parameter called `$model`. Passing `model:`, `maxTokens:` and `messages:` by name to `createStream` requires v0.5.0 or later. The fix is an upgrade through Composer:

```bash
composer require "anthropic-ai/sdk"
```

Once the project is on v0.5.0 or newer, the named-parameter form runs as written:

```php
$stream = $client->messages->createStream(
    model: 'claude-opus-5-6',
    maxTokens: 64000,
    messages: [
        ['role' => 'user', 'content' => 'Draft a booking reminder'],
    ],
);
```